**I'm new to this. I work at a government agency, and we're looking at Specialized Access in Anthropic's Cyber Verification Program. Does our existing authorization count for anything, or do we start from scratch?**

It can count for three requirements. The Government Entities provision for Specialized Access accepts a FISMA Authority to Operate with an annual independent Inspector General assessment against NIST SP 800-53, or an equivalent national scheme. Either one satisfies:

- Managed Devices and Malware Protection, the rules for devices used to reach the Granted Workspace.
- Background Checks, the identity and, where lawful, criminal-history checks on Approved Users.
- Incident Procedure, the documented process for suspected compromise or misuse of the grant.

All other requirements continue to apply, so your agency still has to meet rules such as Multi-Factor Authentication and Network Egress directly.